**Implementation note: a startup check for interleaved-thinking support**

A service that lets teams choose their own Claude model can verify at startup that the choice will reason between tool calls, the behavior that Claude Platform calls interleaved thinking. The Python check sorts model IDs into two supported groups.

```python
INTERLEAVES = {
    "claude-fable-5-2", "claude-fable-5-1", "claude-fable-5",
    "claude-mythos-5-2", "claude-mythos-5-1", "claude-mythos-5",
    "claude-mythos-preview",
    "claude-opus-5-6", "claude-opus-5-5", "claude-opus-5",
    "claude-opus-4-8", "claude-opus-4-7", "claude-opus-4-6",
    "claude-sonnet-5-6", "claude-sonnet-5-5", "claude-sonnet-5",
    "claude-sonnet-4-6",
    "claude-haiku-5-5",
}
NEEDS_BETA = {"claude-opus-4-5-20251101", "claude-haiku-4-5-20251001"}

def interleaving(model):
    if model in INTERLEAVES:
        return "supported"
    if model in NEEDS_BETA:
        return "extended thinking (deprecated) plus beta"
    return "not listed"
```

**First group.** It holds seven Fable and Mythos models (three Fable versions, three Mythos versions and Claude Mythos Preview), six Opus models from 4.6 through 5.6, four Sonnet models and Claude Haiku 5.5. Interleaved thinking is part of adaptive thinking, the mode in which Claude determines when a result needs more thought. The Messages API has it on by default. Managed Agents sets adaptive thinking itself, which leaves interleaving always on there.

**Second group.** Claude Opus 4.5 and Claude Haiku 4.5 are supported under a narrower condition that holds on every platform. They interleave only when two things are combined: extended thinking, which is deprecated, and the beta whose header is `interleaved-thinking-2025-05-14`. The service logs a warning for these two IDs so that their owners see that they depend on a deprecated feature.

**A trap in the names.** Matching on a prefix such as `claude-opus-4` would be wrong, since it lumps `claude-opus-4-5-20251101` together with `claude-opus-4-6`, `claude-opus-4-7` and `claude-opus-4-8`. The same mistake with `claude-haiku` would merge Haiku 4.5 and Haiku 5.5. Exact IDs keep the exceptions separate.